Kofi's notes app syncs through iCloud and sends push notifications. He hears that simulated phones started from Claude Code Desktop may boot with some background features disabled, and he asks whether his tests will break.

The behavior is a memory saver in the iOS Simulator pane, the public beta on macOS that shows an app on a simulated device. When Claude Code Desktop boots an iPhone or iPad simulator, it can turn off unused iOS services such as iCloud and push notifications. Most of these services turn on automatically once an installed app needs them, so Kofi may have nothing to do.

"Most" isn't all: if a service his app needs stays off, he can enable it from **Device > iOS services** in the pane. The feature requires Claude Desktop v19.28495.0 or later.